**I'm pinned to Claude Code v2.1.210. I attached to my background session, but `/mcp` still says "Can't open MCP settings in a background session". Isn't attaching supposed to fix that?**

Attaching doesn't help on your version. From v2.1.208 through v2.1.212, Claude Code refused `/install-github-app`, the `/mcp` settings list, and the authentication actions in the MCP server menu inside a background session even while a terminal was attached. On those versions, run the command from a regular `claude` session, or upgrade. From v2.1.213, these commands work while a terminal is attached and are refused only when none is. Before v2.1.208, they opened their dialog inside the background session.